A procurement manager at a hospital group is vetting an overseas manufacturer before signing a supply contract. He wants to know whether regulators have inspected the plant, written it up for problems, or turned its shipments away at the border.

The Arca Life Sciences plugin for Claude (listed as Arca FDA, Trials & PubMed) covers this kind of FDA record research. Its listing names FDA inspections, Form 483, FDA warning letters, import refusals and enforcement reports, which map onto his questions. It also covers openFDA, Drugs@FDA, FDA approvals and drug approvals, and complete response letters (CRL), should he want the approval history of the products he is buying. Results cite their original sources. Because the plugin searches only the records Arca mirrors, not every database in full, he should not read a missing record as proof that nothing happened.